Because thinking is always on in Claude Opus 5.6, and the model rejects thinking budgets and sampling parameters, Messages API code from Claude Opus 4.6 has to shed all of these along with the `disabled` thinking type. An explicitly chosen effort level takes over from the budget. The same move calls for a supported advisor (its advice is encrypted) with the advisor tool, a review of fast mode requests, batch requests of at most 128,000 output tokens, and the computer use toolset with an updated agent loop. Forced tool use gives way to `auto`.